A tool result that holds only a placeholder, in a Python Agent SDK application, can mean that the Claude Code CLI moved a long-running MCP tool call to the background. The actual result has not been lost; it arrives in a separate message. Watch the stream for a `TaskNotificationMessage` and compare its `tool_use_id` with the ID of the original call, stored below in the application's own variable `pending_call_id`.

```python
if isinstance(message, TaskNotificationMessage) and message.tool_use_id == pending_call_id:
    print(message.status, message.summary)
```